**Which endpoint-specific error codes should my handler expect when blocking a connector?**

*I already handle the standard Claude API HTTP errors. Is there anything extra for Set Connector Request Block, and where in the body do I read it?*

There are two codes beyond the general HTTP errors, and each one appears as the value of `error.details.error_code` in the response body:

- `sandbox_egress_restricted`, with HTTP status 403.
- `block_not_recorded`, with HTTP status 503. The members waiting on the connector were denied, but the Connector Request Block (the record that stops members from asking for the connector) could not be recorded. Repeat the request to finish.

These apply to `POST /v1/organizations/connector_request_blocks/{directory_connector_id}`, part of the Connectors API, which is in beta and available to Claude Enterprise organizations only.